A theater ticketing company is comparing models for a box-office agent that reads seating charts from servers on its internal network. The developer doesn't want to test a model that the private connection won't accept.

MCP tunnels on Claude Platform, which connect a workspace to private Model Context Protocol (MCP) servers, are a research preview on the Claude API. They support these models:

- **Fable:** `claude-fable-5-2`, `claude-fable-5-1`, `claude-fable-5`
- **Mythos:** `claude-mythos-5-2`, `claude-mythos-5-1`, `claude-mythos-5`, `claude-mythos-preview`
- **Opus:** `claude-opus-5-6`, `claude-opus-5-5`, `claude-opus-5`, `claude-opus-4-8`, `claude-opus-4-7`, `claude-opus-4-6`, `claude-opus-4-5-20251101`
- **Sonnet:** `claude-sonnet-5-6`, `claude-sonnet-5-5`, `claude-sonnet-5`, `claude-sonnet-4-6`
- **Haiku:** `claude-haiku-5-5`, `claude-haiku-4-5-20251001`

A comparison of `claude-sonnet-5-6`, `claude-haiku-5-5` and `claude-fable-5-2` therefore stays within the supported set.